A build engineer is adding a step to her pipeline that tells Sentry about each new version and which commits went into it. She looked for a way to post commits to the release afterwards and found none. The Sentry API reference in the sentry-api skill of Anthropic's claude-tag-plugins repository explains why: `/api/0/organizations/{org}/releases/{version}/commits/` supports GET only, and there is no POST on that path. Commits are attached through the `commits` or `refs` arrays in the body that creates or updates the release. Creation has this shape:

```
POST /api/0/organizations/{org}/releases/
{"version","projects":["slug"],"refs":[{"repository","commit","previousCommit"}],"dateReleased"}
```

The `projects` array holds project slugs. For a release that already exists, the update goes by PUT to `/api/0/organizations/{org}/releases/{version}/`.